# Console settings that run commands on a developer's computer

An administrator who manages Claude Code in the terminal from the Enterprise Admin Console can enter JSON on the console's **Claude Code** page, in the format of `managed-settings.json`. Two of the settings in that JSON, `hooks` and `statusLine`, run commands on the developer's computer. Claude Code treats both as managed settings, so the developer sees no request for approval first. Both need Claude Code 2.1.336 or later. An earlier version ignores them and still sends model requests through the organization's connection, the provider or gateway set on the **Connection** page.

These two settings take effect only on a computer that accepts the organization's commands. The same condition governs five console fields:

* **Helper script**
* **AWS profile name**
* **AWS config directory**
* **GCP credentials file path**
* **OTLP headers helper script**

Acceptance depends on the computer's own managed settings. When they name the organization in `forceLoginOrgUUID`, the computer accepts that organization's commands. When the computer has no managed settings, or its managed settings don't name the organization in that key, acceptance is decided per user account: the organization's commands are accepted if no other organization's commands ran in that account during the last 30 days. The `allowedAdminConsoleOrgUUIDs` setting has no influence on this rule.

On a computer that doesn't accept the commands, neither the hooks nor the status line applies. A developer can see the reason by running `/status` in Claude Code, which reports that Claude Code `runs commands only from the organization whose commands ran here first`.